No tool call from Claude may go unanswered, even one the application decided not to execute. That matters when tools must happen in a certain order. If a Claude API response requests five steps and the third one fails, continuing may make no sense, so the application can leave the last two unrun. It then returns five `tool_result` blocks in the next user message, and the skipped pair carry `is_error: true` with a brief explanation. Running the batch sequentially and stopping on the first failure is a valid strategy for such tools.